# Design note: thread sessions, channel sessions, and `!restart` in Claude Tag

Claude Tag keeps conversations apart by giving them separate sessions. Each thread that Claude takes part in runs its own session, and that session holds only that one conversation. Some channels have one additional session that belongs to the channel itself. Claude works from it at the channel's top level, outside any thread, and it is the session that answers when Claude replies to a top-level message in which nobody mentioned it.

This structure explains why the `@Claude !restart` command has no argument naming a target: the place where you send it selects the session. The command exists for two situations, a session that is stuck and a session carrying context that the next reply shouldn't build on. In either case Claude archives the current session and starts a fresh one in its place.

| Where you send `!restart` | What is replaced | What the fresh session starts from |
|---|---|---|
| In a thread | That thread's session | It rereads the thread, keeping what the messages say and dropping everything else the old session carried |
| At the top level of a channel that has its own session | The channel's session | It picks up from where the old session left off |
| At the top level of a channel with no session of its own | Nothing | Claude tells you so in a note only you can see |

Claude posts a confirmation once the replacement is ready. When a restart cannot complete, Claude says so, and running `!restart` a second time is allowed.

Permission to restart matches permission to talk: you need the access required to message the session directly, so a person who can only observe a thread is unable to restart it.